**How do I get `ant` to run my GJSON path on a full page of list results, not on one record at a time?**

Add `--format raw`. On a list endpoint, the Anthropic CLI normally applies the `--transform` path to each item in the list separately. With `--format raw`, the path runs against the whole page.

```sh
# per item: the path selects fields of each agent
ant beta:agents list --transform '{id,name,model}' --format jsonl

# whole page: replace <path> with a path written for the page
ant beta:agents list --transform '<path>' --format raw
```

The two modes start from different objects, so write the path for the mode you choose. Always pass a `--format` value at a terminal: without one, list commands open the `explore` interface, which ignores `--transform` on lists.